# Call, turn, conversation: the three scopes of advisor settings

Each optional setting of the advisor tool acts over a different span of work. The tool is a beta feature of the Claude Messages API (header `advisor-tool-2026-03-01`) in which an executor model consults an advisor model while it generates.

## The call

One consultation is a call, and `max_tokens` bounds it. Everything the advisor outputs during that call counts, its thinking as well as the advice. A result that ran into the bound reports `stop_reason: "max_tokens"`, whereas `"end_turn"` is the typical value.

## The turn

A turn can be longer than one request. Resuming after `pause_turn` continues it, and so does a request whose final message holds nothing but `tool_result` blocks. The `max_uses` allowance carries through such requests without starting over. One exception narrows the scope: when a turn is resumed with a resumption token (Resumable Messages, in beta), the allowance applies request by request, and the turn's total can go past `max_uses`.

## The conversation

The `caching` parameter works across calls within a conversation, enabling prompt caching for the advisor's own transcript:

```json
"caching": {"type": "ephemeral", "ttl": "1h"}
```

The `ttl` is either `"5m"` or `"1h"`, and the default of `null` leaves caching off. The object is a switch. It differs from `cache_control` on content blocks, which marks a breakpoint, because here the server places the boundaries.

The required `model` parameter also matters at this scope. It is part of the tool definition, so replacing the advisor mid-conversation is an edit to the request's `tools`. Such an edit calls for care when thinking blocks are present in the conversation.